# Worked Example: Mapping a Day of Agent Work to Compliance API Activity Types

A developer spends a day testing an agent on the Claude API platform and wants to know what to filter for in the Compliance API activity feed (`GET /v1/compliance/activities`, parameter `activity_types[]`). Each action maps to one type.

| Action | Activity type |
|---|---|
| Uploads a file with POST /v1/files | `platform_file_uploaded` |
| Creates an agent session | `platform_agent_session_created` |
| Attaches a resource to the session | `platform_agent_session_resource_added` |
| Updates that resource | `platform_agent_session_resource_updated` |
| Removes that resource | `platform_agent_session_resource_deleted` |
| Archives a thread in the session | `platform_agent_session_thread_archived` |
| Creates an agent deployment | `platform_agent_deployment_created` |
| Runs the deployment on demand | `platform_agent_deployment_run_triggered` |
| Pauses the deployment | `platform_agent_deployment_paused` |
| Resumes the deployment | `platform_agent_deployment_unpaused` |
| Downloads with GET /v1/files/{file_id}/content | `platform_file_content_downloaded` |

In the afternoon the developer creates a Dream, the name for an asynchronous memory-consolidation job, which yields `platform_dream_created`. The job is cancelled before it completes, so `platform_dream_cancelled` follows. Archiving a Dream would be logged as `platform_dream_archived`.

Cleanup adds a few more entries. Deleting the file with DELETE /v1/files/{file_id} logs `platform_file_deleted`. Editing, archiving and deleting the session correspond to `platform_agent_session_updated`, `platform_agent_session_archived` and `platform_agent_session_deleted`. The same three actions on the deployment correspond to `platform_agent_deployment_updated`, `platform_agent_deployment_archived` and `platform_agent_deployment_deleted`.

Note the name for resuming a deployment: the suffix is `unpaused`.